**When Claude Tag does something in one of our Slack channels, is it logged in as me?**

No. In Slack channels, and in group DMs that include Claude, Claude Tag works under its own service accounts instead of acting as any particular person. An organization Owner provisions that identity, and the result is a separate account for Claude in each system it touches. In Slack it is the Claude app, on GitHub it is the Claude GitHub App, and in every other connected tool it is a service account. There are two cases where your own account comes in. Claude can use your claude.ai connectors for a task you hand it in a channel after you allow it, and a one-to-one DM runs on your claude.ai account if you have connected one.